**We're working out minimum versions for a Zoom camera overlay app. Camera Mode came later than `drawWebView()`, correct?**

Correct, going by the version history in the Zoom plugin's Layers API reference (anthropics/knowledge-work-plugins). `drawWebView()` and `clearWebView()`, which position and hide the app's webview, arrived in Zoom client 5.10.6 with Zoom Apps SDK 0.16.11+. Camera Mode, the Layers mode that overlays content on the user's own camera feed, arrived in client 5.13.1 with SDK 0.16. `cameraModeMirroring` came after that, in client 5.13.5 with SDK 0.16. Of these three entries, the webview methods are the ones listed with the more specific SDK version, 0.16.11+.